Two letters arrive on the same day at a publishing house. One is from a printer the company is still fighting with, and the other is from an author whose dispute was closed. The associate general counsel has to decide whether to open new files.

The `/demand-received` skill in the litigation-legal plugin of Anthropic's claude-for-legal repository treats these direct matches (same counterparty in `_log.yaml`) differently. A direct match with an active matter, like the printer's, is flagged as almost certainly the same matter. Claude is told to recommend adding the letter to the existing matter instead of opening a new one, and to update `related_matters` if it is a tangent.

A direct match with a closed matter, like the author's, is flagged as the counterparty being back. It may be a new dispute (open a new matter) or a resurrected one (reopen or amend), and the user decides which.